When a Claude API request opts in to having prompt cache misses diagnosed, neither the prompt nor Claude's output gets stored. One item does persist for a short time: a fingerprint of cryptographic hashes and token-count estimates, kept so the following request can be compared with this one. The feature is cache diagnostics, and its zero data retention (ZDR) eligibility is listed as "qualified", with restrictions that apply to Covered Models.